Given a file's current ID, the Compliance API's Delete file endpoint deletes that attachment from a project in the new projects experience (`is_coordinated` is `true`). The word "current" matters because each save assigns the file a new ID; List project attachments returns the latest. A Claude Enterprise organization that must keep the file exports it first. When the call succeeds, the API no longer returns the file and the stored content is then erased, though some content can remain.